**Q: I assume the Ratehub Mortgage plugin for Claude only shows fixed rates from the big banks. Is that right?**

No, its coverage is wider on both counts. According to its Claude marketplace listing, Ratehub Mortgage finds the lowest fixed and variable mortgage rates in Canada, and it draws them from the Big Banks as well as top mortgage lenders. The listing also says that the plugin compares real-time mortgage rates and lets people compare options side by side to find the best rate for their budget. These descriptions are the listing's own claims about the plugin, as is the statement that the comparison helps save time and money.